Technicians in the field query an elevator-repair assistant that places the same 100,000-token service manual in front of every question. The developer wants to stop paying full price for that repeated text on Claude Fable 5 and needs numbers before changing anything.

Prompt caching fits: the manual is written to a cache and later requests read it back. On Claude Fable 5, a write costs more than ordinary input, and a read costs far less. Per million tokens, base input is $10, a 5-minute cache write is $12.50, a 1-hour cache write is $20, and a cache read is $1.

For this manual, that means $1.00 uncached, $1.25 for a 5-minute write, $2.00 for a 1-hour write and $0.10 per read. These rates belong to Claude Fable 5; cache read pricing differs on other models.